A developer of a document-review tool wrote a small handler on the Claude API: when one model declines a request, it copies the conversation and sends it to another model. The handler discards the declined response entirely. She wants the already-cached part of those long conversations to be priced as cached content on the second attempt.

Fallback credit does that, and her handler has to redeem it. Prompt caches belong to one model, so a retry writes the conversation to the second model's cache. The credit bills the previously cached part at the cache read price instead.

For a hand-written retry, the step is to keep the token from the refusal and send it with the retry request. Her handler should read that token before discarding the response. Apps that use Claude Platform's server-side fallback or client-side fallback skip this step, because both apply the credit automatically.